**Reading the deleted Plugin's ID from the response**

After a Claude Enterprise organization deletes a Plugin through the Plugins API's Delete Plugin endpoint, the same ID shows up twice in the returned `DeletedPlugin` object:

```json
{
  "id": "plugin_01JyHfbRkZvD1gW7oTqXc3Ne",
  "plugin_id": "plugin_01JyHfbRkZvD1gW7oTqXc3Ne",
  "type": "plugin_deleted"
}
```

The two values always match, yet only one field is the right one for code to read, and that is `plugin_id`. The other one, `id`, is deprecated.